To stop hooks supplied by users, repositories, skills and plugins in a third-party (3P) Claude Desktop deployment, an administrator can use one switch in Setup. It has two side effects to plan for: hooks from the organization's own plugins stop too, and `/goal` is turned off. It also gives way on devices with Claude Code managed settings, where sessions obey those. The switch is `allowManagedHooksOnly` with the value `true`, which v20.24353.0 brought to Setup on 2027-01-05.